`modelCatalogEnabled` and `modelCatalogUrl` are the two settings that handle the model catalog in an offline deployment of Claude Desktop on third-party (3P). Setting `modelCatalogEnabled` to `false` turns the catalog off. Pointing `modelCatalogUrl` at a mirror inside your network is the alternative. If you do neither, the app keeps requesting the model catalog from `downloads.claude.ai`.